**Why naming only the self-hosted beta falls short**

Passing `self-hosted-2026-12-01` alone on the command line removes the CLI's default beta, since the flag replaces that value. List `managed-agents-2026-04-01` alongside it. A second trap is quieter: some releases lose `scope` from standard input and report no error, so the object goes in a flag.

```bash
ant beta:vaults:credentials create \
  --vault-id vlt_011CZkZDLs7fYzm3hXhGLUvx \
  --display-name Tickets \
  --beta managed-agents-2026-04-01,self-hosted-2026-12-01 \
  --auth '{type: wag, mcp_server_url: "https://mcp.example.com/tickets", scope: "tickets:read"}'
```

The extra beta is needed just for this step of giving an agent access: creating a `wag` credential for workload authorization grants (beta) in self-hosted Claude Managed Agents with `ant`.